**Hi! I turned thinking off on Claude Sonnet 5.5, but my tool-using app still gets thinking blocks in the response. Is that a bug?**

That's expected. Claude Sonnet 5.5 turns off thinking on the Messages API with `"between_tools"`, shown here as a Python SDK argument:

```python
thinking={"type": "between_tools"}
```

With this value, Claude Sonnet 5.5 doesn't think up front, but progress updates still arrive as thinking blocks. Those are what you're seeing, so your code should be ready to handle that block type. A request with no tools returns only text.

The value works at `high` effort or lower. It differs from `"disabled"`, which models such as Claude Haiku 5.5 accept and which means no thinking at any point in the turn.